**Q: I've shipped LLM features for a while, so I care about evaluation more than demos. My understanding is that the Anthropic webinar with Lovable goes into how they pick and measure models. Correct?**

Yes. "Building for production ready use-cases: How Lovable scales with Claude", the on-demand webinar from Anthropic and Lovable, lists this among its topics. One part explains how Lovable evaluates and implements large language models (LLMs) in production to support diverse user personas, that is, different types of users. Another part covers what Lovable measures in terms of performance, and how it develops with Claude to ship what Anthropic's page calls the best outcomes for Lovable's customers on velocity and code quality.